**Every sandbox request fails, even to listed hosts**

If all traffic from self-hosted Claude Managed Agents sandboxes on Kubernetes comes back as `503`, look at the cluster's network. The egress gateway, a proxy between sandboxes and the internet, identifies each sandbox by the address of its pod, and it needs that address in its original form. Most likely something rewrites the addresses on the way, which is what kube-proxy does under its `--masquerade-all` option.